# The anatomy of minutes in the corporate-legal board-minutes skill

Anthropic's claude-for-legal repository includes a corporate-legal plugin whose board-minutes skill drafts minutes in a company's house format, meaning its own established style. That format is stored in `~/.claude/plugins/config/claude-for-legal/corporate-legal/CLAUDE.md`, and Step 4 of the skill tells Claude to use it and not to default to a generic format. The seed minutes, the user's own sample minutes from which the format was learned, act as the template. Claude is to replicate their structure, header, resolution language and level of discussion detail.

The skill also sets out a standard structure, which is to be adapted to the house format. It has seven parts in a fixed order. A header block gives the meeting type or committee, the company name, the date and the location. The opening comes next, then the attendees, the approval of previous minutes, one section for each agenda item, the adjournment and the signature block. The signature block carries a line for the secretary, and some formats add a countersignature by the chair.

Four details make up the opening: who called the meeting to order and at what time, whether proper notice was given or waived, the quorum stated as N of M directors present, and the secretary's name. A waiver of notice is attached as an exhibit if applicable. Attendees fall into three lists: directors present, directors absent, and those "also present." The third list covers management, outside counsel and guests, each with a role.

Approval of the previous minutes uses standard language and needs the date of the prior meeting. Claude is to take that date from the board calendar in the same CLAUDE.md file if it is available. Otherwise the draft shows [DATE OF PRIOR MEETING].